Turning a prose Q3 performance report into a markdown table with Metric and Value columns can be split into four LLM steps: extraction, conversion to percentages where possible, descending sort, and table formatting. Each prompt carries a brief sample of the desired output, as the extraction prompt shows:

```python
"""Extract only the numerical values and their associated metrics from the text.
Format each as 'value: metric' on a new line.
Example format:
92: customer satisfaction
45%: revenue growth"""
```

Anthropic's December 2024 Claude Cookbook notebook "Basic workflows" keeps the four prompts in `data_processing_steps` and runs them with its non-production Python call `chain(report, data_processing_steps)`.